A game studio keeps a separate Claude Platform workspace for each title, and a tools programmer is automating who joins which one. His configuration file reuses names like `developer` and `admin`, copied from the list of Claude Console organization roles.

Workspaces have their own role names, each with a `workspace_` prefix. There are four:

- `workspace_user`
- `workspace_developer`
- `workspace_admin`
- `workspace_billing`

These are distinct from the five organization roles of a Claude Console organization (`user`, `claude_code_user`, `developer`, `billing`, `admin`), and the workspace list has no Claude Code entry. For workspace membership, his file should hold one of the four workspace values. Workspaces and workspace members are managed through the Admin API, which lives under `https://api.anthropic.com/v1/organizations/*` and appears in the SDKs under `client.beta.organization`.